**Content tools and table tools in Superhuman Docs: a comparison**

Superhuman Docs appears in the Claude marketplace as a plugin under the tagline "Create, search, update docs and tables", at the address claude.com/marketplace/plugins/superhuman-docs. Its stated purpose is to link Claude with Superhuman Docs and bring a user's docs, tables and data into their AI workflow. Two of its tool families, content and tables, differ in size and in how their names are organized.

**Size.** The content family has four tools. The table family has ten, which makes it the largest group in the plugin.

**Structure.** Content tools form one flat set: `content_read`, `content_modify`, `content_duplicate` and `content_image_upload`. Table tools divide into four subgroups:

- Whole tables: `table_create`, `table_delete`
- Columns: `table_columns_read`, `table_columns_manage`, `table_columns_delete`
- Rows: `table_rows_read`, `table_rows_manage`, `table_rows_delete`
- Views: `table_view_manage`, `table_view_delete`

**Shared wording.** Read is the only action word found in both families. It appears once on the content side, in `content_read`, and twice on the table side, for columns and for rows.

**Different wording.** The content family uses modify, whereas the table family uses manage. Every table subgroup includes a tool ending in delete, four in all, and no content tool does. Duplicate and upload occur only among the content tools.

**Spelling details.** Columns and rows are plural in the tool names, as in `table_rows_manage`, but view is singular, as in `table_view_manage`. The column and row subgroups have the same three endings, read, manage and delete, while the view subgroup has only manage and delete.